**How to prepare an organization for Claude Code 2.1.340**

Claude Code 2.1.340 (December 8, 2026) contained several changes that call for action from whoever rolls it out. Work through them in this order.

1. **Review `managed-settings.json` on self-hosted runners before updating.** In a breaking change, the release made self-hosted runner sessions use the cloud provider and sign-in command found in that file, with the usage on your own cloud bill. Delete any provider or sign-in command there that you don't want, and do it ahead of the update.

2. **Find unattended runs that move files.** The release changed accept edits mode to ask before each `mv` command. A headless, background or scheduled run in that mode needs an allow rule such as `Bash(mv *)`.

3. **Search Windows skills and instructions for `\\`.** Backslash handling in Bash commands on Windows was changed to match Git Bash. Check every command that has two backslashes in a row.

4. **Read the gateway's startup output.** The release added warnings for four settings, such as `chatTabEnabled`, that Claude Desktop stops accepting on December 17, 2026.

5. **Adjust expectations for third-party plugins.** For plugins installed from third-party marketplaces, the release changed delivery so that most edits to a plugin's marketplace listing arrive only with a new version or a reinstall. If a listing edit hasn't reached someone, those are the two routes.

After updating, `claude --version` confirms the installed version.